Someone customizing the partner-built Common Room plugin may need to understand how its tool references work, or want more detail on the optional calendar connector that lets call prep and weekly briefings look up meetings. Both subjects are covered in one place. For this plugin, found in Anthropic's `anthropics/knowledge-work-plugins` repository, the file to open is `CONNECTORS.md`.